# Worked example: reading two permission answers

A transcript fetched from the Compliance API's "Retrieve remote session messages" endpoint can contain control blocks, which record events such as permission requests for tool calls. An answer to such a request has the `subtype` `permission_response`. Two answers follow, trimmed to the fields under discussion.

```json
{"type": "control", "subtype": "permission_response",
 "decision": "allow", "decided_by": "user",
 "scope": "session", "reason": null}
```

```json
{"type": "control", "subtype": "permission_response",
 "decision": "deny", "decided_by": "none",
 "scope": null, "reason": "expired"}
```

In the first block, `decision` is `allow`. `decided_by: "user"` means the answer was sent from the session owner's signed-in Claude app, which does not show that a person was present. `scope: "session"` extends the allow to later calls of the tool in this session. The other scopes are `once` (this call), `site` (later calls for one website), `always` (the user's other sessions too) and `other` (more than this call, in another way). `reason` is null because it is null on an allow.

The second block is a denial. `decided_by: "none"` says that nobody answered, and `reason: "expired"` says that nobody answered in time. `scope` is null, as it is on a deny. A denial could instead carry `no_user_present` (nobody was there to ask), `error` (the request could not be shown or answered), `policy` (a rule or setting refused the call), `stopped` (the turn was stopped) or `other`.

The remaining value of `decided_by` is `service`, meaning Anthropic decided. `decided_by`, `scope` and `reason` are also null when not known, and `decision` is null when the server cannot tell what the answer decided.

`decision` also appears on `remote_tool_call` events, which are requests sent to the user's computer. There it is `allow` when the request was sent as allowed, `deny` when the session reported the call declined, and otherwise null. On other events it is null.